**The Small Business plugin for Claude: what it is and how to direct it**

A Claude plugin is a bundle of skills together with the connectors those skills read from. A skill is a set of instructions for one specific task. The Small Business plugin, which needs a Pro, Max, Ultra, Team or Enterprise plan, applies this idea to the tools a business already uses: accounting, payments, CRM, design, contracts, email, files and calendar.

Because the instructions come with the plugin, Claude already knows the steps for a range of tasks once it is installed, and a prompt for one of them only has to be a few words. The owner describes the job in plain English. Claude reads the data, does the work, and shows the result before anything sends, posts or pays.

Larger jobs are handled by skills that call other skills. `/pay-the-bills`, `/close-month` and `/plan-payroll` are examples: each one runs a few of the plugin's other skills in sequence and asks for the owner's decision between steps. A job with several stages is therefore still a single request.

Running the plugin well is an act of delegation with two moves. The first is putting the job into plain words so that Claude picks the right skill. The second is staying involved while the work happens and reading what Claude stages before anything goes out. In this arrangement Claude is a collaborator that the owner directs: it brings the capability, while the intent and the judgment calls remain with the person who runs the business.